Managing a marketing backlog, drafting blog posts and supporting outbound communications once took dedicated staff time at a small carbon removal company in North America. AI agents for marketing operations, powered by Claude, now automate those tasks there. Anthropic's case study reports this marketing automation as one of the results at Charm Industrial.